**Can a Claude Code hook tell where an MCP server came from?**

*We have MCP servers from a plugin and others set up for the project. When Claude calls one of their tools, can my pre-call hook see which kind it is?*

Yes, from Claude Code v2.1.274 onward. When a PreToolUse hook (the event that fires before a tool call is processed) runs for an MCP tool, the input includes an extra object called `mcp_server`. It holds the server's `name` and a `source` that records where the server's definition came from. Possible `source` values include `plugin`, `sdk`, and configuration scopes such as `user` and `project`, and that list isn't complete.

This object arrives alongside the usual `tool_name`, `tool_input`, and `tool_use_id`. If you use it to decide what to trust, rely on `source`, not `name`.